**Q: We'd like our Managed Agents resources to live as files under version control. If I ask Claude Code about it, what does its API skill recommend?**

Since Claude Code 2.1.282, the `claude-api` skill recommends `ant apply` for keeping Managed Agents resources as version-controlled files:

```bash
ant apply
```

The change in 2.1.282 was an update to the skill's guidance: `ant apply` is the command the skill names when the goal is to hold Managed Agents resources in files under version control. The same release also updated the `claude-api` skill's guidance on how refusals are billed.